**How to share a classic Claude project with your organization**

This applies to Team and Enterprise plans only, and to classic projects only. Projects on the new version (beta) can't be shared with other members.

**Step 1: Choose the audience.** There are three ways to share:

- Individual sharing adds specific team members by email.
- Bulk sharing adds multiple users at once from an email list.
- Organization-wide sharing opens the project to everyone, either when you create it or afterward. A project that was created as private can later be made visible to the whole organization. If an Owner or Primary Owner has disabled public projects, this option is unavailable both at creation and afterward.

**Step 2: Choose a permission level.**

- "Can view" lets a member see the project's contents, knowledge, and instructions and chat within the project, but not edit it.
- "Can edit" lets a member change the instructions and knowledge, add or remove members, update member settings, and contribute to the project.

Because "Can edit" includes control over membership, "Can view" is enough for someone who only needs to chat with Claude in the project.

**Step 3: Tell people where to look.** Recipients get an email notification when a project is shared with them, and they can find it in the "Shared with me" tab.

**Step 4: Adjust over time.** As the project's creator, you can modify permissions or remove access as needed. Multiple members can contribute documents, create chats, and work together in the same project.